No finding of infringement, and no finding of non-infringement, is ever supposed to come out of Claude's IP triage across trademark, copyright, patent and trade secret matters. The output flags factors that cut each way and stops there. The skill that sets this rule describes it as its loudest guardrail: `/infringement-triage`, part of the ip-legal (IP Counsel) plugin in Anthropic's claude-for-legal repository.